Writing error handling for an admin tool, Kwame wonders which of his calls could fail because a Claude configuration group already contains the most domain entries it can take. He has one function that creates these entries and several others that work with them.

He needs that check only in the first function. In the beta Claude Tag organization API, the group is a Bundle and each domain entry in it is a Bundle Domain. The error code `domain_limit_exceeded` means the Bundle holds as many Bundle Domains as it can, and only a create returns it. It arrives with HTTP status 400 and a `BetaDomainLimitExceededErrorDetails` object as its `details`:

```
error_code: "domain_limit_exceeded"
```

Kwame adds a branch for `domain_limit_exceeded` to his create function and leaves it out of the others.